**Questions and answers: error codes in connector sign-up with Claude**

These answers cover sign-up from a connector, part of signing in with Claude. This is a beta service, so its endpoints, parameters and behavior can change. Two requests are involved. Claude's request reaches your authorization server and asks for access to the person's account with you. Your sign-in request goes to `auth.claude.com` and asks who the person is.

*Which values go into an error redirect?*
Use the `redirect_uri` and `state` that arrived in Claude's request, not the `state` that you generated for your own sign-in request. With placeholders, the redirect looks like this:

```text
CLAUDE_REDIRECT_URI?error=access_denied&state=CLAUDE_STATE
```

*Are there outcomes that skip this redirect?*
There are two. An unmatched `state`, or an `iss` that is missing or wrong, leads to an error page on your own site. A request saved more than 30 minutes earlier gets no redirect at all.

*My sign-in request came back with `access_denied`. Do I pass that straight to Claude?*
No. Hold on to Claude's saved request and show your login page with a way to cancel. Send `error=access_denied` if the person then cancels.

*What if the person says no on my permission screen?*
The permission screen is your page where a person allows an OAuth client, such as Claude, to access their account. A refusal there leads to a redirect with `error=access_denied`.

*When is `server_error` the right code?*
Use it when your sign-in request failed for a reason other than `access_denied`, you kept Claude's request and offered another attempt, and that attempt failed too. Then redirect with `error=server_error`.